An Anthropic federation rule offers two ways to test an Okta token on a value besides the Client ID in `sub`: the `claims` map and a Common Expression Language (CEL) `condition`. In Claude API Workload Identity Federation, that value reaches the access token through an optional step on the Okta side. An administrator opens the authorization server's **Claims** tab and adds it there as a custom claim.